**`platform_file_content_downloaded` showed up in our Activity Feed. What triggers it, and what are its siblings?**

That activity type means a file's content was fetched through Claude's Files API with `GET /v1/files/{file_id}/content`. The Compliance API's Activity Feed has two other Files API types. An upload (`POST /v1/files`) is logged as `platform_file_uploaded`, and a deletion (`DELETE /v1/files/{file_id}`) is logged as `platform_file_deleted`. The feed records these operations when they come from the Claude Console, a CLI sign-in or a Developer API key, and only while your organization's Compliance API is on. Listing files and retrieving metadata produce no entry.